**`deploymentLogo` in Claude Desktop on 3P**

`deploymentLogo` is a string key, available since version 5.11492.0 but not in the Admin Console, that puts a logo at the app's bottom left in place of the user's initials and in announcements. Unset, there is no logo. In Setup you can choose an image. The value has this form:

```
data:image/png;base64,<the file's base64 text>
```

Line breaks are ignored, and a web address is not read. Limits are 32,768 characters (a file of about 24 KB) and 1,024 pixels a side. A picture that is not square is cropped.